`spellcheck` is the Claude Code setting that underlines misspelled words in the prompt input while you type. It relies on a spell checker that you install yourself: aspell, hunspell or ispell. Only the text in the input box gets checked. The key is unset by default, which leaves spell checking off. It belongs in user or managed settings. This example enables it with the `en_GB` dictionary:

```json
{
  "spellcheck": { "enabled": true, "language": "en_GB" }
}
```